The `frame-ancestors` directive fixes an `X-Frame-Options` console error for a website embedded in an MCP App in Claude. The site sends the directive and lists two entries in it: the connector's sandbox host and `https://claude.ai`. The sandbox host is the host under `claudemcpcontent.com` from which the connector's views load. The fix works because a browser that receives both headers obeys `frame-ancestors` rather than the `DENY` or `SAMEORIGIN` value in `X-Frame-Options`.